**First time doing this, sorry if it's basic. To skip the setup token on our Claude Enterprise MCP tunnel, must I make both a CA and a cert for the proxy?**

Only the certificate authority (CA) is mandatory. Using your own certificates always means that you create the CA, which an Owner or Primary Owner then adds in claude.ai.

The server certificate for the tunnel stack's proxy is optional. Leave it out and you are on the "your own CA" option, where the stack's setup component issues and renews that certificate. It stops being optional in two cases: when the CA key must stay out of the deployment, and when you deploy with `kubectl apply` or Kustomize. If you issue it, you also check and renew it.